Swapping a two-source comparison for a one-source task is "not differentiation, just a different assignment." Two related mistakes shrink a social studies standard for below-level students in the same way: taking the essential question out of their work, and asking them to identify where the lesson calls for them to argue. Claude is told to avoid all three under R2, the standard scope preservation rule in Anthropic's `k12-lesson-differentiation` skill.